**Reference Directory: Claude Connectors for Legal Organizations**

A connector links Claude to a specific data source. MCP Connectors do this over the Model Context Protocol (MCP), an open standard that lets Claude query a provider's system directly, so the work does not depend on an uploaded copy. Anthropic's guide to Claude for the legal industry ties this design to a requirement of legal work: confidentiality and privilege must be preserved end to end.

The guide lists the connectors it considers most relevant to legal organizations in eight categories.

| Category | Connectors |
|---|---|
| Contract lifecycle and drafting | Docusign, Ironclad, Definely |
| Document management | iManage, NetDocuments |
| Legal research and case law | Trellis, Midpage |
| Deal rooms and transaction documents | Box, Datasite |
| E-discovery and review | Everlaw, Relativity, Consilio |
| Legal AI assistants, skills and expert network | Harvey, Legora, LawVu, SolveAI |
| Productivity and collaboration | Asana, Google Workspace, Microsoft 365, SharePoint, Slack |
| Public service | Free Law Project, Courtroom5, Descrybe, Boardwise |

Reading the list from the other direction helps a team match the systems it already uses to a category. An organization that uses iManage or NetDocuments falls under document management, and one that uses Everlaw, Relativity or Consilio falls under e-discovery and review. Trellis and Midpage are the two names for research and case law, while Box and Datasite cover deal rooms. Docusign, Ironclad and Definely sit under contract lifecycle and drafting.

The largest group is productivity and collaboration, with five entries. Harvey, Legora, LawVu and SolveAI share a category for legal AI assistants, skills and expert network, and Free Law Project, Courtroom5, Descrybe and Boardwise make up the public service group.